An aquarium-care advisor already lets the Claude API summarize old chats about water tests. Its developer now wants to decide what happens when Claude's earlier reasoning no longer matches the conversation it came from.

That control is `thinking.block_binding.prefix_mismatch_behavior`, which takes `"error"` in tests or `"drop_block"` in production. The compaction header doesn't cover it. The setting needs its own beta header, `thinking-binding-controls-2026-08-01`, and a request that also uses compaction carries `compact-2026-09-04` alongside it. In Python, both go in `betas`:

```python
import anthropic

client = anthropic.Anthropic()
response = client.beta.messages.create(
    model="claude-fable-5-1",
    max_tokens=8192,
    betas=["compact-2026-09-04", "thinking-binding-controls-2026-08-01"],
    thinking={
        "type": "adaptive",
        "block_binding": {"prefix_mismatch_behavior": "error"},
    },
    messages=[{"role": "user", "content": "Why is my nitrate rising?"}],
)
```

Both headers are betas, and the example runs on Claude Fable 5.1. On Claude Sonnet 5.5 and Claude Haiku 5.5, `block_binding` works only with adaptive thinking.